**Q: Any known routing problems in Zoom's CRM-Sample before I reuse its structure?**

Two were reported by the partner-built Zoom plugin for Claude in its phone skill reference, `crm-sample-validation.md`, which reviews https://github.com/zoom/CRM-Sample. First, the middleware matcher and the route naming were inconsistent, with a singular and a plural form both in use. Second, the sample's modal uses an API route that the review found to be missing.

```
/call-log  vs  /call-logs
/api/calls/[id]
```

The first line shows the naming conflict, and the second is the absent route. Both appear in the review's list of contradictions and drift issues, and its guidance is to treat the sample as an architectural reference.